Samuel is designing a sync from a sales team's CRM to the Claude API. Each customer has thirty custom fields, including a long free-text notes box, and his plan is to attach all of them as labels on the customer's record.

That plan exceeds the limits. The record is a user profile, which describes an entity that a platform serves through the API, and labels go in its `metadata`, a map of string key-value pairs. On the beta Update User Profile endpoint, `POST /v1/user_profiles/{user_profile_id}`, the `metadata` parameter allows at most 16 keys. A key can be up to 64 characters long, and a value up to 512 characters.

Samuel therefore picks no more than 16 of the thirty fields, keeps their names within 64 characters, and shortens or skips notes that run past 512:

```json
{"metadata": {"segment": "retail", "account_owner": "west-team"}}
```